# The Practice Profile in legal-builder-hub

The `legal-builder-hub` plugin in the anthropics/claude-for-legal repository helps users discover and install community legal skills. It maintains three records. One is a practice profile holding trusted sources, update preferences and deployment context. Another is `allowlist.yaml`, which gates installs, and the third is an install log. The plugin's cold-start interview learns the practice profile and update preferences and stores them in a plain-text file that the plugin reads every time. All of it can be changed later.

Two parts of the hub depend on this profile. The starter-pack recommendation reads from it, and so does the filtering done by the auto-updater. A generic profile therefore produces a generic starter pack of skills that are plausibly useful but not matched to the user's work. Specific answers about what kind of lawyer the user is and what they do most produce recommendations that fit the actual practice.

The cold-start-interview skill is strict about where the profile's content comes from. It tells Claude to build the profile from the user's answers alone and not to read personal Claude history, other conversations or the CLAUDE.md in the home directory. When something relevant was mentioned earlier in the same conversation, such as the user's firm or team, Claude is to ask before including it. Nothing enters the configuration unless the user types it or approves it.

User answers are also checked. If a user gives a rule citation, statute number, case name, deadline, threshold, jurisdiction or registration number, the skill has Claude sanity-check it, where that is possible, before writing it down. A conflict is raised for confirmation with the tag `[premise flagged — verify]`. The skill's stated reason is that a wrong fact written into CLAUDE.md propagates into every future output.